**`document`, `image`, `container_upload`: what each one accepts**

`document` is the Claude Messages API content block for two kinds of Files API upload: PDFs (`application/pdf`), used for text analysis and document processing, and plain text (`text/plain`), used for text analysis and processing. `image` is the block for uploaded images. `container_upload` covers datasets and other files, whose MIME type varies, and passes them to the code execution tool for data analysis and visualization. In each case the block points to the stored file by its `file_id`, and such references work on any Claude model that supports the file type in question.